Running a whole tool-using conversation with Claude from start to finish takes one method call in the Anthropic Go SDK, once a runner exists. You collect your tools in a `[]anthropic.BetaTool` slice, named `tools` below, and describe the request with a model, a `MaxTokens` value and the opening user message.

```go
params := anthropic.BetaMessageNewParams{
	Model:     anthropic.ModelClaudeSonnet5_6,
	MaxTokens: 1024,
	Messages: []anthropic.BetaMessageParam{
		anthropic.NewBetaUserMessage(anthropic.NewBetaTextBlock("What's the weather in Tokyo?")),
	},
}

runner := client.Beta.Messages.NewToolRunner(tools, anthropic.BetaToolRunnerParams{
	BetaMessageNewParams: params,
})

message, err := runner.RunToCompletion(context.Background())
```

The runner comes from `NewToolRunner` on the SDK client's `Beta.Messages`, and the method that carries the conversation to its end, returning a message and an error, is `RunToCompletion`.